**`transcript_page_read_limit_exceeded`: which parameter did I get wrong?**

Possibly none. Most 400 responses from the Claude Compliance API point to a rejected parameter or header, or to the API not being enabled, but this one is different. The local session messages endpoint (local sessions are those that run on users' machines) can return it for a very large session even when every parameter is valid. It means that a page of that session's transcript is too large to read.

Detect it through `error.details.error_code`, and do not resend the same request. In Python, with `status` as the HTTP status and `body` as the parsed JSON:

```python
code = body["error"].get("details", {}).get("error_code")
too_large = status == 400 and code == "transcript_page_read_limit_exceeded"
```